Claude Mythos 5.2 became the subject of an Anthropic announcement on November 30, 2026, which stated that the model was now available in AWS GovCloud (US). According to that announcement, U.S. public sector security teams could apply to work with Claude Mythos 5.2 for cyber defense, and the model was reached through Amazon Bedrock in AWS GovCloud (US).